**Q: I opened my Claude Code session from my phone with Remote Control, and the start of the chat is missing. Did I lose it?**

Check whether you see one of these two Claude Code messages: `Remote Control doesn’t show this conversation’s earlier messages on your other devices`, or a notice that begins `Earlier messages aren’t shown here because`. Either one tells you that the earlier part of the conversation isn't displayed on the device you're using now. To see that history, go to the computer that runs the Claude Code session and read the earlier messages there.